# Handover memo: taking over the Claude Managed Agents sandbox namespace

You now own the `cma` namespace, where the `cma-sandboxes` Helm chart runs our Claude Managed Agents self-hosted sandboxes. Three matters need your attention.

**Access requests.** Anyone who obtains the environment key can read all sessions in the environment and post tool results to it. Several ordinary-looking permissions in this namespace lead to that key, so keep their holders, human or service account, to the smallest possible number. They are reading or changing Secrets, creating pods or any object that produces pods, modifying a running pod, executing a command in the dispatcher's pod, and attaching a debug container to it. Write access to Secrets matters because the Secret with the key also contains `ANTHROPIC_BASE_URL`, which determines where the dispatcher sends the key.

**Checking the install.** Use `cma-dispatcher preflight` from your own machine with your kubeconfig. It does not belong inside the dispatcher pod, because it inspects templates, RuntimeClasses, StorageClasses, the namespace and the Deployment, which the dispatcher's Role does not grant. It requires `ANTHROPIC_ENVIRONMENT_KEY`, `ANTHROPIC_ENVIRONMENT_ID` and `ANTHROPIC_BASE_URL` in its environment, the same three values the Secret holds. The base URL has to be one that your machine can reach. Since the check needs the key, whoever runs it is a key holder.

**The certificate deadline.** The dispatcher's self-signed TLS certificate, which sandboxes trust as their CA, was issued with `-days 825`. Renew it ahead of day 825 by repeating the commands that created it and then restarting the dispatcher. Sandboxes running at that moment keep trusting the previous CA until they are replaced.